**Q: I administer Claude for Government and have gone through the admin portal twice looking for the toggle that hides the older-servers notice for everyone. Where is it?**

There isn't one. In Claude for Government, the admin portal has no setting that hides the Claude Desktop notice "Claude may stop connecting to some older servers". The notice goes away by itself within 24 hours of appearing. Users who don't want to wait can dismiss it themselves: they click **Done** if the **Details** window is open, then click the **X** on the notice at the top of the app. You may be thinking of Claude Desktop on third-party (3P), where an administrator can hide the notice through configuration.